Effort is a setting on the Claude Platform with which developers choose how hard Claude works on a task. Customers quoted on Anthropic's Claude Platform page mention several levels of it when comparing Claude Opus 5.5 with Opus 5: the lowest effort setting, medium effort and high effort.